Long conversations don't force Claude to rediscover the same tool again and again. In the Claude API, a tool located through the tool search tool on an early turn can be called on later turns directly. Each new request should return earlier assistant content exactly as received, so the search call (`server_tool_use`) and its outcome (`tool_search_tool_result`) both stay in the messages. The outcome block contains pointers to the discovered tools, called `tool_reference` blocks, and the API expands them into complete definitions throughout the history, including in old turns.